The scope of client-side fallback is the Messages API and nothing else. This beta middleware in the Claude SDKs retries a refused Messages request on the next model in a list that the developer supplies. Managed Agents is outside that scope, so a developer building on Managed Agents can't rely on the middleware and must deal with a refused turn separately.